**`~/.claude.json` in Claude Code**

`~/.claude.json` is a fifth file that Claude Code keeps in addition to its four settings files. Claude Code writes it for itself, and you don't need to edit it. The file holds your account details, MCP server configurations, per-project state such as trust decisions, and the global config keys that the `/config` command writes for you. It is separate from `~/.claude/settings.json`, the user settings file.